Picture a service that sends some requests to Claude Haiku 5.5, some to Claude Opus 5.6 and the rest to Claude Sonnet 5.5. Its maintainer wants to know where each model stands in its lifecycle. There is no need to hunt for a separate status list per family, because one Claude Platform page gives the lifecycle status of every Claude model, including the legacy Claude Sonnet 5.5. That page is Model deprecations, at https://platform.claude.com/docs/en/about-claude/model-deprecations.